Twenty engineers share one Linux machine for Claude Desktop SSH remote sessions, and Tomás, the administrator, is tired of pasting the same alert configuration into each person's home folder.

He can cover every user at once by putting the alert hooks (commands that the Claude Code engine runs on the host when a turn waits, finishes, or fails) in the host's Claude Code managed settings. On Linux, that file is `/etc/claude-code/managed-settings.json`.

One side effect needs attention first. By default, Claude Code managed settings on the host replace the policy that Claude Desktop supplies, even if they hold only hooks. A file added just for alerts would therefore displace that policy. With `parentSettingsBehavior` set to `"merge"`, Claude Desktop's policy still applies, layered under the host's own policy, which is the setting Tomás needs if he wants to keep it.